**Two ways an MCP state ID can go missing**

A slightly wrong, hallucinated identifier is one way a stateful MCP tool call can fail; an identifier lost from context during conversation compaction is the other. Both arise because passing `basket_abc123` to each relevant call is the model's job, whereas session-scoped state left tracking to the server. This division of labor comes from explicit state handles, the pattern that SEP-2567 (created 2026-03-11) leaves for cross-call state after removing Model Context Protocol sessions.